**New sandbox pods stopped running sessions after we enabled file copying**

*Self-hosted Claude Managed Agents on Kubernetes. We switched on copying files in and out of sandboxes this morning, and no new sandbox pod runs a session. Our sandbox image was built a few releases ago. Related?*

Very likely. With a sandbox image from before your release, new sandbox pods can't run any session once copying is on. Every sandbox image has to be built with the scripts and the `ant` version that ship in your release's archive, and images that you maintain yourself are included in that rule. Rebuild all of them from that archive. For any environment that you haven't switched yet, do the rebuild first and turn on copying afterward. Copying belongs to the Files API, which is in preview on self-hosted servers.